**How to cache a large document automatically with the Claude API in TypeScript**

This procedure applies when one long text, for instance about 50KB of reference material, is reused across many Claude API requests. Prompt caching makes that repeated context cheaper on later calls.

1. Load the document into a string, here called `largeDocumentText`.
2. Pass that string as the `system` prompt.
3. Put the user's question in `messages`.
4. Set `cache_control: { type: "ephemeral" }` at the top level of the request, next to `model` and `max_tokens`. This is automatic caching, the easiest form to adopt, and it caches the last cacheable block.

```typescript
import Anthropic from "@anthropic-ai/sdk";

const client = new Anthropic();

const response = await client.messages.create({
  model: "claude-opus-5-6",
  max_tokens: 16000,
  cache_control: { type: "ephemeral" },
  system: largeDocumentText, // e.g., 50KB of context
  messages: [{ role: "user", content: "Summarize the key points" }],
});
```

Expect the opening call to cost the full amount. The lower price begins with subsequent requests, and it applies to the cached part of the prompt alone.

When forecasting how much the cache will save, look up the cache read price for the specific model in use. A cache read is the reuse of previously cached content, and its price varies between models, so a percentage that holds for one model cannot be assumed for `claude-opus-5-6` or any other.